Each month, a property-management service collects tenants' meter readings as spreadsheets, and an agent is supposed to check them for anomalies. The developer's first draft uploads every spreadsheet through an API call before the agent starts work.

That upload step has no counterpart in Claude Managed Agents on Amazon Bedrock (beta), because there is no Files API there. A new session instead names the files and folders that it should work with, and these can be in two places. One is the sandbox, where the session's tools run. The other is Amazon S3 buckets, an option that applies when the sandbox is Amazon Bedrock AgentCore Runtime.

For the meter readings, the service can put the month's spreadsheets in an S3 bucket, run the session on AgentCore Runtime, and name those files when creating the session.